To ask a Model Context Protocol (MCP) server for its supported versions, capabilities and identity, a client has no method-specific arguments to fill in. Under specification version 2026-07-28, the `params` object contains only the standard `_meta`, where this example client states its protocol version, its name and version, and its capabilities. Setting `method` to `server/discover` completes the message:

```json
{
  "jsonrpc": "2.0",
  "id": "discover-1",
  "method": "server/discover",
  "params": {
    "_meta": {
      "io.modelcontextprotocol/protocolVersion": "2026-07-28",
      "io.modelcontextprotocol/clientInfo": {
        "name": "ExampleClient",
        "version": "1.0.0"
      },
      "io.modelcontextprotocol/clientCapabilities": {}
    }
  }
}
```